The owner of a three-person recruiting agency already pays for Claude and has watched a friend's browser fill in CRM entries from calendar meetings. She suspects this is limited to some special plan for large companies, and she asks what she would need in order to try it.

Her subscription is enough. Claude in Chrome is available to all paid plan users, and getting it means installing the extension in Chrome. To try the same task, she installs the extension, logs into Google Calendar and Salesforce in Chrome, and asks Claude to log today's calls. Claude works with those existing browser sessions, so she has no integrations to configure.